Get Service Account Workspace Member, the Claude API endpoint that reads a service account's membership in a workspace, has an example 200 response with six fields:

```json
{
  "created_by_actor_id": "created_by_actor_id",
  "implicit": true,
  "service_account_id": "service_account_id",
  "type": "service_account_workspace_member",
  "workspace_id": "workspace_id",
  "workspace_role": "workspace_admin"
}
```

In this example the boolean `implicit` is `true`, `type` is `"service_account_workspace_member"`, and `workspace_role` is `"workspace_admin"`. The ID fields hold placeholder strings.